Developers at Sana's agency complain that their replies wait in line behind background chores, such as naming a session. She wants the LLM gateway to serve the main conversation first.

Claude Code's `x-claude-code-request-class` gateway hint header states what kind of request is arriving. When hint headers are on, it is sent on every request, with one of five values:

- `main`: a turn of the main conversation
- `subagent`: a turn of a subagent
- `workflow`: an agent running inside a workflow
- `compaction`: the summarization request that compacts a conversation
- `auxiliary`: side requests such as session titles, classifiers, and summaries

Sana ranks `main` highest and `auxiliary` lower in her queue. The header needs Claude Code v2.1.273 or later, and at a custom base URL it arrives only when `CLAUDE_CODE_GATEWAY_HINT_HEADERS=1` is set.